Handling cases with multiple procedures, along with other more complex clinical registry scenarios, was the next step that one Claude customer said it planned for its AI capabilities. Clinical registries need specific answers from medical records, such as whether a surgical patient developed an infection within 30 days. The company with this plan was Carta Healthcare, whose Lighthouse abstraction platform is powered by Claude, and the plan appeared in the Claude customer case study about Carta Healthcare.